Anyone at Medallion can audit the payer-rules exchanges between engineers and the company's AI teammate, because all of them take place in a Slack channel. Human experts inside the company oversee the answers and correct them, so the AI isn't working by itself. According to Anthropic's September 14, 2026 article on healthcare organizations, the teammate supervised in this way is Claude Tag, then in beta.